Every build server in Leila's dashboard is called `$(hostname)`. She had pushed one identical Claude Code settings file to all of them with `host.name=$(hostname)`, expecting each to fill in its own name.

Claude Code doesn't expand the value of `OTEL_RESOURCE_ATTRIBUTES`, so those characters arrive exactly as typed. The name has to be written out in each machine's file. On every remote machine, Leila adds the variable to the `env` block that turns telemetry on, in the managed settings file that Claude Desktop SSH sessions read. For the server `build-7`:

```json
{
  "env": {
    "CLAUDE_CODE_ENABLE_TELEMETRY": "1",
    "OTEL_METRICS_EXPORTER": "otlp",
    "OTEL_LOGS_EXPORTER": "otlp",
    "OTEL_EXPORTER_OTLP_PROTOCOL": "grpc",
    "OTEL_EXPORTER_OTLP_ENDPOINT": "http://collector.example.com:4317",
    "OTEL_RESOURCE_ATTRIBUTES": "host.name=build-7"
  }
}
```

The next server gets the same block with its own literal name.